Two volunteers making an iPhone app for a community theater's rehearsal schedules assume that Claude calls made through Apple's framework come free with the operating system. They opened an Anthropic account for a key and never looked at its billing page.

They need to look before going further. Claude for Foundation Models, the beta Swift package that connects Claude to Apple's Foundation Models framework on the OS 27 betas, sends requests from the app directly to the Claude API. That usage is charged to the organization's Anthropic account at standard API pricing.

To use the package, their organization must therefore have one of two things in place: an available credit balance or an active billing method. For budgeting, the volunteers can treat each schedule summary that a Claude-backed `LanguageModelSession` produces as ordinary Claude API usage, priced by standard API rates.